**Analytics Agent: Snowflake and Databricks only, right?**

No, the list is wider than those two. The Analytics Agent plugin in the Claude marketplace names Snowflake and Databricks, and it also works with other warehouses and databases, on one condition: your AI tool has to be able to query them. Beyond warehouses and databases, it works with two file types, CSV and SQLite. A person whose data sits in a CSV export or a SQLite file can therefore ask it questions without having a warehouse at all. For any other database, the thing to check is whether the AI tool you use can already run queries against it.